**Getting a PDF into the interactive viewer**

To bring a PDF up in the live viewer that Anthropic's PDF Viewer plugin provides, a user runs this command:

```
/pdf-viewer:open
```

It belongs to a set of four slash commands that ship with the plugin in the anthropics/knowledge-work-plugins GitHub repository. Its three companions are `/pdf-viewer:annotate` for markup, `/pdf-viewer:fill-form` for form fields and `/pdf-viewer:sign` for signature or initials images.